The Seed documents table closes the practice profile template of `ai-governance-legal`, the AI Governance plugin in Anthropic's claude-for-legal repository. Seed documents are the materials a team shares during the cold-start interview. The table logs the location, date reviewed and notes for five document types: the AI or acceptable use policy, a reference impact assessment, a key vendor AI agreement, the model inventory, and the allowlist or blocklist.